# Code review: testing cheap drivers with an Opus advisor (Python, Claude API)

This experiment, from the Claude Cookbook cost optimization guide (August 9, 2026), gives two cheap driver models access to the advisor tool, which puts a more capable model on call. `run_eval`, `adjudicate` and `TOOLS` are the notebook's own helpers and tool list, and the eval is ten insurance claims.

```python
advisor = {"type": "advisor_20260301", "name": "advisor", "model": OPUS}

for label, model, effort in [
    ("sonnet · low + opus advisor", SONNET, "low"),
    ("haiku + opus advisor", HAIKU, None),
]:
    for trial in (1, 2):
        run_eval(
            partial(
                adjudicate,
                model=model,
                effort=effort,
                cache=True,
                tools=TOOLS + [advisor],
                betas=["advisor-tool-2026-03-01"],
            ),
            label,
            quiet=True,
            trial=trial,
        )
```

**Two `model` values.** The one inside the `advisor` dict names the advisor, and the one passed to `adjudicate` names the driver. Both are set correctly.

**Tool wiring.** The advisor is appended to the driver's existing tools, and the beta is enabled with `advisor-tool-2026-03-01`. From there the driver decides when to consult.

**Effort.** `None` for Haiku is right, since Haiku 4.5 takes no effort parameter. The guide's model-and-effort ladder does the same, passing `"high"`, `"medium"` or `"low"` explicitly for Opus and Sonnet only.

**Trial loop.** Keep it. Pass rates and the particular claims missed change between runs of an unchanged configuration, so one trial can mislead.

**Results.** The Haiku driver reached 9/10 and 7/10, up from 7/10 and 4/10 alone, while cost per task climbed from about $0.02 to $0.1266 and $0.0952. Sonnet at low effort scored 8/10 twice with the advisor, which was no better than its 9/10 and 8/10 without one. Neither pairing met the 10/10 bar.